**What the sample async loop's 10 retries cover**

`max_retries` is raised from the Anthropic Python SDK's default of 2 in the sample async tool loop for the Claude Messages API:

```python
client = anthropic.Anthropic(max_retries=10)
```

Those retries usually span under a minute, or longer when the API says how long to wait. The loop ends if the last one fails, and also on any error that the SDK doesn't retry. Its `finally` block then stops the work of the calls still running, so a longer outage ends that work by default.